A finance analyst is building a business case for automating a recurring internal review. Her CFO will ask two things: how much another company saved, and what it could do with the money afterwards.

AES, a global energy company, automated its internal safety audits with Claude on Google Cloud. Anthropic's case study reports that audit expenses were reduced by 99%. It says this reduction allows AES to allocate resources more effectively, potentially enabling greater investment in renewable energy expansion and innovation. The word "potentially" matters for the analyst's write-up: the 99% cut is reported as a result, while the extra investment in renewables is described as a possibility that the savings open up. She can present the first as an outcome at AES and the second as a possible use of the freed resources.